Before a product launch, Adaeze, a backend engineer at a travel booking company, has to plan how much traffic her service will send to Claude. She wants to read the ceilings that apply to the whole company's account from a script, so the plan rests on the actual values.

The Claude Platform Organization API has an operation for this, called List Organization Rate Limits. It lists the Messages API rate limits for the organization:

```
GET /v1/organizations/rate_limits
```

The path contains no workspace ID, because the result concerns the organization. If Adaeze later needs the limits of a single workspace, that is a different operation, List Workspace Rate Limits, at `GET /v1/organizations/workspaces/{workspace_id}/rate_limits`. For the organization's Messages API rate limits, the shorter path is the one to call.